**Q: How much modeling detail does the clinical-trial-protocol skill's template expect for a primary endpoint?**

Section 9.4.2 of `FDA-Clinical-Protocol-Template.md`, in Anthropic's anthropics/healthcare repository, asks for the statistical procedure or procedures that will analyze each primary endpoint. Its examples are multiple regression, repeated measures mixed models, logistic regression and Analysis of Covariance (ANCOVA). The protocol should describe the covariates and factors in the model, give a rationale for the covariates, and explain how they will be selected to achieve a parsimonious model. If the decision to specify covariates is deferred to the Statistical Analysis Plan (SAP), the protocol should indicate that in Section 9.4.2.